Setting a plain Anthropic model ID in an environment variable, as shown below, does not bypass your per-version mappings in Claude Code v2.1.200 or later. IDs given through `ANTHROPIC_MODEL`, any `ANTHROPIC_DEFAULT_*_MODEL` variable, or `--model` are looked up in the `modelOverrides` map, though a managed `availableModels` list limits that lookup to overrides from managed settings. Versions older than v2.1.200 behaved differently and sent those values to the provider unchanged.

```bash
export ANTHROPIC_DEFAULT_OPUS_MODEL='claude-opus-4-6'
```